The isolved People Cloud connector for Claude covers both time off and pay for individual employees. On the time off side, an employee can check balances and submit requests. On the pay side, the connector shows pay history with full earnings and deduction detail, and it presents withholding in plain language. Its listing in the Claude marketplace notes that capabilities depend on the organization's isolved configuration and enabled services.